# Decision guide: where should a Claude Code rule live?

Claude Code reads rules, which are markdown instruction files, from a project's `.claude/rules/` directory and from your personal `~/.claude/rules/` directory. Pick the form by asking where the instruction has to apply.

**Only for certain files in one project.** Write a path-scoped rule. Put a `paths` field in YAML frontmatter at the top of the file, and the rule applies only when Claude works with matching files:

```markdown
---
paths:
  - "src/api/**/*.ts"
---
```

**For those files even when a shell command edits them.** Path scoping falls short here, because a change made with a command such as `sed -i` doesn't load a path-scoped rule. Move the instructions to a rule that loads at session start by leaving `paths` out.

**In every project on your machine.** Use `~/.claude/rules/`. These user-level rules suit personal preferences, and shared rules kept there need no external-import approval.

**In selected projects, from one shared copy.** Symlink it, for example `ln -s ~/company-standards/security.md .claude/rules/security.md`, or link a whole directory with `ln -s ~/shared-claude-rules .claude/rules/shared`. A target outside the working directory counts as an external import, so you must approve external imports for the project first. Even then, linked rules that set `paths` don't load, which rules out this option for path-scoped rules stored outside the working directory.

**To override a rule at the other level.** No placement does this. User-level rules load first and project rules appear later in Claude's context, yet neither set takes precedence. When the two conflict, Claude may follow either, so edit them until they agree.